**Does a resumed stream start where the last one stopped?**

It starts earlier than that. A client using the Resumable Messages beta on the Claude API receives the whole unfinished block again, from its beginning, in the stream of the resuming request. Deltas flagged `"replayed": true` come first and cover what the paused response had returned, and deltas flagged `"replayed": false` then extend the block. Ahead of both groups, the block is opened afresh by a `content_block_start` event.